**Q: I've got a lead agent that spawns helpers, and the team takes forever because it's so thorough. How do I get it to care about time?**

Show it a clock, then give it a reason to hurry. The Claude Cookbook notebook "Multi-agent teams under latency pressure and budgets" (Python, published September 18, 2026) does this with only the Messages API. One team clock starts with the task, and every agent sees it before every turn as a line like `[elapsed 252s]` at the end of the newest user message. Pacing then changes through one of two additions: a single sentence saying time matters (latency pressure), or a budget on the clock line, such as `[elapsed 252s / 600s]`. The notebook defaults to `claude-fable-5-1`. The approach has not been fully tested on Claude Opus 5 and earlier models.